`ZOOM_REDIRECT_URI` is a standard `.env` key in the Contact Center environment variable reference of the Zoom plugin, a Claude plugin in Anthropic's knowledge-work-plugins repository. It holds the OAuth callback URL. The reference ties the need for this variable to one condition, the user OAuth flow, and says its value is found in Zoom Marketplace -> OAuth redirect/allow list.